A member's organization role on Claude Platform determines whether that member can create three kinds of key. They are service account keys, keys for the default workspace (the workspace that every organization has, where access follows each member's organization role), and keys scoped to the organization instead of to a single workspace. The organization role is distinct from a workspace role like Workspace Developer, which a member holds in one particular workspace.